Ben is about to file a bug against a colleague's MCP server. A tool call that produced logs a minute ago now produces none in the MCP Inspector, and all he did was switch a logging control off.

The silence is correct behavior. On a modern connection, one using the 2026-07-28 revision of the Model Context Protocol, the Inspector's **Logs** tab shows a **Log Level per Request** control. Picking a level stamps `_meta["io.modelcontextprotocol/logLevel"]` on every subsequent request, and the stamp is visible in the request body on the Network tab. Setting the control to **Off** omits the `logLevel` key entirely. A modern server must not send logs for a request that did not opt in, so the same tool call yields nothing.

Ben picks a level again to get logs back. The Inspector repository's test server config `test-servers/configs/logging-modern-http.json` reproduces this behavior.